**Decision guide: which workspaces should a Claude OpenTelemetry destination cover?**

Each OpenTelemetry destination, meaning an OTLP endpoint that the Claude API sends spans to, receives spans only from the workspaces it covers. You pick the coverage when you add the destination.

| You want | Choose |
| --- | --- |
| The whole organization, including the Default Workspace and workspaces created later | **All** |
| A fixed list of workspaces | **Selected** |
| The behavior of **All** with certain workspaces left out | **All except** |

Coverage can overlap. Spans go to every enabled destination that covers the workspace where the request or session runs, so a workspace covered by two enabled destinations reports to both.

**Should workspace owners opt in themselves?** Then **Selected** is the mode to use. Someone with the developer role in the organization and the Workspace Admin role in a workspace can add that workspace to a **Selected** destination or take it out. They set the **Workspace** filter to their workspace and open **More actions** in the destination's row.

**Might the choice change?** It can be edited later. On the Console's OpenTelemetry settings page, with the **Workspace** filter showing **All**, click the destination, adjust the **Workspaces** section and click **Save**.

**Are you on Claude Platform on AWS?** The Console there has no Workspace Admin role, so your IAM policy decides who can add or remove a workspace, as well as who can manage destinations. Admin API calls are signed with AWS credentials and sent to `https://aws-external-anthropic.{region}.api.aws`, and one call can include only your AWS account's workspaces in that Region.